**Q: What's the basic pitch for Shopify for Claude? One line is fine.**

The Shopify plugin's listing in the Claude marketplace says that Shopify for Claude makes starting, running and growing an online store "as easy as having a conversation." That wording is the listing's own claim about the plugin. The listing backs it with two cases. Someone starting out describes what they sell, creates a store with Shopify's AI store builder, adds products and sells online. Someone already running a Shopify store connects it in order to manage inventory across locations, create discount codes, review orders and customer details, and pull analytics on performance.